**Q: Where's the button to customize a Claude plugin?**

Open your plugins in Claude, select the plugin you want to change, and choose **Edit with Claude** from its menu. That starts a customize session, a conversation in which Claude rewrites the plugin's skills around your team's tools, standards, and reference material.

If Claude tells you that customizing is only available in the desktop app, start the session in Claude Desktop instead. Plugins you add on the web or in Claude Desktop are saved to your account rather than to one computer. Also check where the plugin came from: you can edit Anthropic's pre-built plugins and ones you add or build, but not one your organization manages or one a teammate shared with you.